**Q: In the Zoom Probe SDK, is `startToDiagnose` the call for testing audio and video?**

No, `startToDiagnose` starts the comprehensive network diagnostic. The probe-sdk skill in the partner-built Zoom plugin for Claude assigns audio and video testing to two targeted calls, `diagnoseAudio` and `diagnoseVideo`. In the skill's common lifecycle pattern, those targeted diagnostics are step three, after media permissions have been requested and devices enumerated. The network diagnostic follows as step four, and its stats are streamed to the UI. The final report and readiness gates come after both kinds of diagnostic.